**Q: For failed tool calls I've been planning to send both `is_error: true` and `status: "failed"` to be safe. Any problem with that on Claude's beta Messages endpoint?**

Yes, pick one. A `tool_result` block cannot carry `status` and `is_error` together. Sending both would be redundant in any case, because `failed` means the same thing as `is_error: true`.

```json
{
  "type": "tool_result",
  "tool_use_id": "call_006",
  "status": "failed",
  "content": "Connection timed out"
}
```

The `status` field describes the state of the tool call after this result, and the values `completed` and `failed` both end the call. You can also omit `status` entirely. In that case the call ends as `failed` when `is_error` is true, and as `completed` otherwise.